Inspecting a file's metadata and deleting that file are very different actions, yet in the Files API used with Claude Managed Agents they address the same URL. Anyone writing raw HTTP requests has to pick the verb with care: `GET` reads the metadata, while `DELETE` removes the file. In the TypeScript SDK the two are `client.beta.files.retrieveMetadata(id)` and `client.beta.files.delete(id)`. The path that they share is `/v1/files/{id}`; the file's content lives at a longer path, `/v1/files/{id}/content`.